**Two reasons a cleared Claude Code session can still thrash**

After `/clear`, the `Autocompact is thrashing` error can return for two different reasons. Either a file or tool output in the fresh conversation fills the window again, or the content loaded at startup leaves too little working room. Claude Code's `/context` command tells them apart. A `Messages` row that is the biggest points to the first case: use smaller reads, a focused `/compact`, or a subagent. Rows above `Messages` that add up to more point to the second case: reduce what loads at session start.